**Q: If one of our policy limits isn't enforced in a WSL Code session, Claude Desktop shuts the session down, right?**

No, the session keeps running. In Claude Desktop 18.19841.0 or later, Claude Desktop asks Claude Code in WSL whether it applies your organization's policy values. When Claude Code answers no and a limit from your policy is missing from the Claude Code managed settings applied instead, the Code session continues and shows the user a message about the policy.

The check reports the gap without blocking work, so the user can go on with that limit absent. To correct it, set `parentSettingsBehavior` to `"merge"` in the Claude Code managed settings that the WSL distribution uses, then have the user start a new session.